**`ProbeUnderVerifyPrefix`**

`ProbeUnderVerifyPrefix` holds every object write and delete permission of the verify role in the Amazon S3 Terraform file for Enterprise Frontier Safeguards (EFS). That role serves "Test setup" and later checks, and its policy is `anthropic-verify`.

```hcl
{
  Sid    = "ProbeUnderVerifyPrefix"
  Effect = "Allow"
  Action = [
    "s3:PutObject",
    "s3:GetObject",
    "s3:GetObjectVersion",
    "s3:DeleteObject",
    "s3:DeleteObjectVersion",
  ]
  Resource = ["${local.bucket_arn}/verify/*", "${local.bucket_arn}/safeguards-data/verify/*"]
},
```

Companion statements add `s3:ListBucketVersions` on the same two prefixes (`ListVerifyVersions`) and reads of the bucket's configuration (`ReadBucketConfiguration`). The code comes from a copy meant for review; customers run only the **Connect storage** dialog box's file.